# Starting from a transaction hash in TRES invoice and bill matching

The `tres-invoice-bill-matching` skill, part of the TRES Finance plugin for Claude Code, closes an open ERP (accounting system) invoice or bill against a blockchain transaction in the TRES ledger. Its third step fetches whatever object the user already knows and produces ranked suggestions for the other side of the match. Branch A applies when the user has a transaction hash, and Branch B applies when the user has an invoice or bill ID or number. A user who supplies both has already determined the match, so the skill sends Claude straight to Step 5, where the payment account is configured.

Branch A opens with this GraphQL query:

```graphql
query GetTx($hash: String!) {
  transaction(identifier: $hash, currency: "usd", limit: 1) {
    results {
      id identifier timestamp platform
      children {
        id amount balanceFactor isInternalTransfer
        fiatValue
        sender    { identifier displayName isInternal }
        recipient { identifier displayName isInternal }
        asset { symbol identifier }
      }
    }
  }
}
```

The `children` are the transaction's sub-transactions, and Claude has to pick the relevant one. The skill's rule is to skip gas and internal transfers and to prefer the sub-transaction that has the user's wallet on one side and an external counterparty on the other. When more than one qualifies, as with a swap that has multiple legs, Claude presents them and the user chooses.

Direction comes from the chosen sub-transaction's `balanceFactor`. A negative value marks an outflow, so the search is for a bill to close. A positive value marks an inflow, so the search is for an invoice.